# How to draft a custom skill for Claude, starting from one sentence

A custom skill is a folder whose `SKILL.md` file tells Claude how to do a task. These steps take it from an idea to a draft.

1. **State the task in one sentence, then note what a good result looks like.** The sentence becomes the skill's `description`, and the remaining notes become its instructions. To get help with drafting, ask Claude to use the skill-creator skill and then edit what it produces.
2. **Write the frontmatter.** This is the block between `---` lines at the top of `SKILL.md`, holding `name` and `description`. Claude uses the `description` to judge when the skill applies.
3. **Write the body.** These are the instructions that Claude follows after the skill applies.
4. **Move long background into `references/`.** Claude reads files in this optional folder only when a step calls for them, which keeps `SKILL.md` uncrowded. Name each file by path at the step where it's needed.
5. **Put templates, images and data files in `assets/`.** Claude copies or fills in the contents of this optional folder instead of reading them for guidance.

The result for a branding task looks like this:

```markdown
---
name: brand-guidelines
description: Apply Acme Corp brand guidelines to presentations and documents, including official colors, fonts, and logo usage.
---
Use these guidelines whenever you produce a document or deck for Acme.

1. For wording, follow `references/voice-and-tone.md`.
2. For slides, start from `assets/slide-template.md`.
```

The first step sends Claude to writing rules that it reads, and the second to a slide outline that it fills in.